If an established Claude Team organization shows a connector that no Owner remembers enabling, one possible explanation dates from November 2026, when Anthropic added connectors to some Team organizations that already existed. A connector is a link through which Claude reaches an outside app or service. The organization's current set is listed under Organization settings > Connectors, which is also the place to remove an entry.